Priya is the only lawyer at a growing logistics company, and her inbox fills with non-disclosure agreements and vendor contracts faster than she can read them. She wants to spend her time on the difficult ones.

Anthropic's Claude for Legal repository (anthropics/claude-for-legal) offers two named agents for this, both in the `commercial-legal` plugin and both started with one command:

```
/commercial-legal:review
```

The NDA Triager sorts inbound NDAs into GREEN, YELLOW or RED, so that only the hard ones land on a lawyer's desk. The Vendor Agreement Reviewer takes a vendor MSA (master services agreement), checks it against the team's playbook, and produces a redline memo. Priya treats both results as drafts: every output from these plugins is meant for attorney review and is not legal advice, so she verifies them herself.